AWS Secrets Manager, Google Cloud Secret Manager, HashiCorp Vault, and Azure Key Vault are the four secret managers in which a self-hosted Claude Managed Agents server can keep vault credentials. A vault credential is one that agents use, such as the value the server puts in the `Authorization` header of a call to an MCP server. Any one of the four can serve as the store. Access to self-hosted Claude Managed Agents is requested through your Anthropic account team.